**Q: We're writing a drug protocol with Anthropic's clinical-trial-protocol skill, and I'm curious how the bibliography gets organized. What are the groupings, and do we need all of them?**

The References section that Step 4 of the skill (anthropics/healthcare repository) asks Claude to write has six lettered categories, each with a target count. Category A holds 5-10 FDA guidance documents, and B holds 10-20 similar clinical trials. C is for 5-10 device-specific references. D covers background literature with 10-20 entries, E covers intervention documentation with 2-5, and F lists 5-10 regulatory references. Category C applies only if the intervention is a device, so a drug protocol like yours would leave it out and use the other five.